Wei, a patent researcher on the Claude Max plan, tried to game the calendar. He held off on using Claude until Wednesday, reasoning that his week of usage would start counting from his first message and run until the following Wednesday.

That trick has no effect. The Max weekly usage limit resets at a fixed day and time each week that is assigned to his account. The reset day and time stay the same no matter when he starts using Claude or when his subscription began, and he receives his full weekly allowance every cycle. To plan heavy searches sensibly, he should open Settings > Usage, which shows his next reset time, and schedule his biggest jobs around that moment rather than around his first message.